Set Up Slack Channel, the channel setup request of the Claude Tag API (beta, Claude Enterprise only), confirms four conditions first and returns `404` if one isn't met:

* The channel is in the workspace.
* The channel isn't archived.
* Claude's Slack app can see the channel.
* The app is installed in the workspace.

For an organization that owns the workspace through an Enterprise Grid, the installation must be on the Grid.